The demand-intake skill in Anthropic's claude-for-legal litigation-legal plugin begins by loading `~/.claude/plugins/config/claude-for-legal/litigation-legal/CLAUDE.md`. From it the skill takes demand-letter practice (insurance-tender timing, the materiality threshold for matter creation, any seed-doc templates), landscape (counterparty type, repeat-adversary patterns), risk calibration to pre-estimate materiality, and house style. Tone, compliance period, marking and signer are not practice-level defaults; they are set for each matter.